**Briefing for an admin considering No Cows**

*What is being installed.* No Cows appears among the plugins in the Claude marketplace on claude.com. It puts the no-cows board in Claude by way of the no-cows MCP (Model Context Protocol) connector.

*Who receives it.* The listing says that an admin installs the plugin one time and that everyone then has it. The admin's decision is therefore made on behalf of everyone, which is the reason to read the listing's warning about the tools before installing.

*What the warning says.* By the listing's own account, some of the tools in No Cows do more than display information. They can:

1. post
2. publish
3. close
4. delete
5. change access

These effects reach two places, the no-cows board and Forgejo. The warning applies to some of the tools, and the listing text does not itself say which tool has which effect.

*What the listing rules out.* It states that none of the tools moves money.

*Where the detail is.* The listing points to the README, where a part headed "What this server's tools can do" lists each one. An admin who wants to know which tools could delete something or alter access, on the board or in Forgejo, can check there before the one installation that makes No Cows available to everyone.